A crossword-construction tool uses Claude Fable 5.1 to plan themes and a specialised non-Claude model to propose grid fills in the same conversation. The developer has been restarting the Claude chat after each fill, afraid that a foreign turn spoils Claude's earlier reasoning.

The restart is unnecessary. With preserved thinking, the Claude API checks that the conversation before each replayed `thinking` block is unchanged, and a non-Claude turn passes on two conditions. First, the turn is appended after the existing history as an ordinary assistant message with `text` and `tool_use` content and no `thinking` blocks. Second, nothing earlier changes.

When both hold, the thinking from before the fill stays valid, and so does the Claude Fable 5.1 thinking minted after it. The fill therefore goes at the end of `messages`, never spliced between older turns.